**The `anthropic-workspace-id` header in Update Workspace (Claude Platform on AWS)**

`anthropic-workspace-id` is a request header that appears in the Update Workspace example for Claude Platform on AWS. It is filled from the variable `$ANTHROPIC_AWS_WORKSPACE_ID`:

```bash
-H "anthropic-workspace-id: $ANTHROPIC_AWS_WORKSPACE_ID"
```

The header is sent in addition to `$WORKSPACE_ID`, which ends the URL path `/v1/organizations/workspaces/$WORKSPACE_ID`. Neither the example for the Claude API at `api.anthropic.com` nor the one for Google Cloud (Anthropic managed) includes `anthropic-workspace-id`.